Token counting has stable status everywhere it is offered, and on the Claude API every active model supports it. The feature determines a message's input tokens before sending. Its other platforms are Amazon Bedrock, Claude Platform on AWS, Microsoft Foundry, and Claude Models on Google Cloud in both the Anthropic managed and Google managed forms. On Amazon Bedrock's bedrock-runtime, it is available through Amazon Bedrock's `CountTokens` API.